A release-notes agent for a mobile banking SDK fetches changelogs from a Git server that the team allowed. The developer gave the agent no write token and assumes that nothing can be pushed from the sandbox.

That assumption fails on Claude Managed Agents (beta). A cloud environment grants network access host by host and does not distinguish between operations. Once a host is in `allowed_hosts`, the sandbox can send it uploads as well as downloads, including `git push` and package publishing.

Withholding a token does not close the gap either. The sandbox can use any credential that a command supplies, even one that someone planted in text the agent reads, such as a commit message containing a token and a push command. The developer should treat each allowed host as a possible upload destination and list only hosts the team operates or trusts.